During due diligence on a distributor, a reviewer finds a total typed in by hand and a cell showing #DIV/0!. She wants a firm list of what must be true before she trusts the numbers. The datapack-builder skill in the investment-banking plugin of Anthropic's financial-services GitHub repository has such a list in the data accuracy part of its final delivery checklist, which is completed before the Excel data pack is delivered.

All numbers must trace to a source, whether documents, URLs or data servers. All calculations must be formula-based, with no hardcoded calculated values, a rule the skill says ensures accuracy and allows dynamic updates. Subtotals and totals must be verified. The balance sheet must balance, so that Assets = Liabilities + Equity. No #REF!, #VALUE! or #DIV/0! errors may remain. Both problems the reviewer found break these items.